**Q: I assumed that with Claude Managed Agents we would still be hosting the agent runtime ourselves. Is that the case?**

A: No. The firm builds the agent, and Anthropic runs it as a cloud service. Claude Managed Agents is Anthropic's suite of composable APIs for building and deploying cloud-hosted agents on the Claude Platform, and its primary users are platform and engineering teams. Four pieces of production scaffolding come built in: long-running sessions, scoped permissions, managed credential vaults and full execution tracing. Anthropic's guide "Claude for the financial industry" lists the product as best for running custom agents as hosted cloud services with Anthropic handling the runtime.